**Q: I approved Claude Code reading an artifact a minute ago and now it wants approval for the same one again. Shouldn't it remember?**

Not always. If Claude Code can't confirm who made the artifact (a live page published on claude.ai), or can't confirm a cloud session's network setting, it asks before the Artifact tool reads the page, and your approval covers that one request only. A later read can therefore bring up another prompt.

Auto mode handles this case differently. There, the classifier that reviews actions can approve or block the read instead of asking you. These prompts come in addition to any that your permission mode or rules call for.